`agent_toolset` outputs and MCP tool outputs in Claude Managed Agents became subject to automatic spilling on May 19, 2026. Any output exceeding 100k characters, which is about 25k tokens, was written to a file in the sandbox. In place of the whole result, the model was given a truncated preview together with the file path. The full content stayed accessible, because the model could read it from that file.